The plant manager checks her phone at the start of the shift and wants the day's numbers without scrolling through a long chat message.

Claude for Manufacturing's shared reply rules make an exception for reports, which are read on a page rather than in the chat. It covers three: the morning report, the Operations page and the supplier bid comparison. The condition is that this run wrote the full page somewhere the person can open, meaning a publish returned its URL, or the page was saved as an HTML file and the reply names that file. The reply is then a summary of about 150 words. The hard limit is 200 words, and the skill is told to count before sending.

When nothing could be written, because there was no file writer and no publish, the whole page is printed in the reply instead.